**Lookup fails for an actor ID in last month's activity**

*My report turns Activity Feed user IDs into names using the Compliance API's users list. A few IDs have events but no matching user record. How?*

Those people were most likely removed from the organization. List organization users includes only active members, and a removed user drops out of it immediately. The Activity Feed behaves differently: the person's historical activity stays queryable for the full retention window, indexed by the same `user_...` ID as before.

So an ID with events but no directory record is expected, and your report should handle it. You can still pull that person's past activity by passing the ID in the Activity Feed's `actor_ids[]` filter.